Wedding season is approaching, and Amara's catering business has nine enquiries waiting for written offers. Her brother, who runs a building crew, has a similar backlog and doubts that a proposal tool would understand hands-on trades.

Both of them are covered by one component of Automations.app's Proposal & eSign Proposals plugin in the Claude marketplace. The component is named `events-and-field-services-proposals`, and Automations.app's listing says it writes event, photography, catering, construction, field services, facilities, and logistics proposals. Catering is named there, which fits Amara's enquiries, and construction is named too, which fits her brother's jobs. A photographer or a logistics firm working on the same wedding would turn to the same component for their own proposals.